**What do the values in the "Sign-up with Claude" column mean?**

**Answer:** That column, on your connector's row in the Claude Console, is where the review result for sign-up from your connector (beta) shows up. Anthropic doesn't email it.

- **Test link only:** the **Continue with Claude** dialog box appears on the test page alone.
- **In review:** Anthropic is reviewing the connector.
- **Live:** the dialog box reaches users within about 2 hours.
- **Not approved:** Anthropic support can tell you why, and you can request review again.

One value is ambiguous. An approved connector keeps reading **Test link only** until Anthropic turns on the dialog box, so don't submit it a second time. Ask Anthropic support whether yours was approved.